**Code review dispute: a teammate raises an exception on any unlisted `content_unavailable_reason` type. I say let it through. Who's right?**

You are. The Safety Cases API (beta) doesn't fix the set of types in a flagged message read. Anthropic can add new types for three fields: `actor` (the recorded sender), `read_reason`, and `content_unavailable_reason`, which sits inside `details`.

A tool that raises on an unfamiliar value would fail the first time one of those additions reaches it. Write explicit handling for the types you know, such as `user_actor` or `safeguards_review`, and add a default path that accepts the rest. Check your teammate's code for the same strictness on `actor` and `read_reason`, since the rule covers all three.